To reach Claude in Amazon Bedrock from a shell with AWS credentials and no SDK, send a signed cURL request to the `bedrock-mantle` URL for `us-east-1`. The session token travels in `x-amz-security-token`, the API version is `2026-10-21`, and the key pair goes in `-u`. The body names a model, a token limit, and messages. Signing is handled by `--aws-sigv4`.

```bash
curl https://bedrock-mantle.us-east-1.api.aws/anthropic/v1/messages \
  -H "anthropic-version: 2026-10-21" \
  -H "content-type: application/json" \
  -H "x-amz-security-token: $AWS_SESSION_TOKEN" \
  -u "$AWS_ACCESS_KEY_ID:$AWS_SECRET_ACCESS_KEY" \
  --aws-sigv4 "aws:amz:us-east-1:bedrock-mantle" \
  -d '{"model": "anthropic.claude-opus-5-5", "max_tokens": 1024, "messages": [{"role": "user", "content": "Name three rivers."}]}'
```